**Which role values apply when you add a Workspace Member in the Claude API?**

The field name `workspace_role` appears on both sides of the Claude API's Create Workspace Member endpoint, which adds a User to a Workspace. The two sides have different types and different sets of values, so the right list depends on whether you are sending or reading.

*When you send a role.* The request body has two parameters: `user_id`, a string with the ID of the User, and `workspace_role`, the role for the new Workspace Member. In the request, `workspace_role` has the type `NoBillingWorkspaceRole`, and you choose one of four values:

- `"workspace_admin"`
- `"workspace_developer"`
- `"workspace_restricted_developer"`
- `"workspace_user"`

The value cannot be `workspace_billing`. If the goal is to give someone the billing role, Create Workspace Member is not able to assign it.

*When you read a role.* The endpoint returns a `WorkspaceMember` object, the record of the membership. There, `workspace_role` has the type `WorkspaceRole`, which has five values: the four above plus `"workspace_billing"`.

The practical rule follows from the type names. A form, command-line flag or configuration file that feeds this endpoint should offer the four `NoBillingWorkspaceRole` values. A parser or enum that models the `WorkspaceMember` object should cover all five `WorkspaceRole` values. Sharing a single list between the two purposes either offers a role that the request cannot carry or omits a value that the object type allows.